**A bug report that mentions yesterday's conversation**

A customer of a home-brewing recipe app writes that the assistant gave odd advice yesterday. The app started that session through the API of a self-hosted Claude Managed Agents server, and the developer is about to write a script to dig it out.

The server's console, a webpage at the same address as the API, can open it. He selects **Sessions** in the sidebar and then selects the session. This is the route to any session other than the one just started, including those that an application started through the API. His role limits the list. With the `developer` or `user` role he sees only sessions created under his own sign-in. If the app used the server API key, the session appears only to administrators, who see everything on the server.